# Design note: identity, workspaces and credentials in the `ant` CLI

**Purpose.** This note sorts the authentication-related additions that Anthropic's `ant` CLI received in May and June 2026, so that a deployment can choose a minimum version.

**How the CLI authenticates.** Version 1.5.0 (2026-05-04) added three client features at once: Workload Identity Federation, interactive OAuth and auth profiles.

**How a workspace is selected.** Two separate releases touched workspaces, and they are easy to confuse.

- Version 1.6.0 (2026-05-05), one day after 1.5.0, allowed targeting a workspace for the OIDC (OpenID Connect) federation token exchange. This addition concerns the exchange step.
- Version 1.13.0 (2026-06-30) added the global `--workspace-id` flag. Its effect is to set a request header named `anthropic-workspace-id`.

**Credentials in the Managed Agents API.** These additions were API coverage for Managed Agents, listed separately from the client authentication features above. Version 1.7.0 (2026-05-06) added vault validation, together with multiagents, outcomes and webhooks. Version 1.12.0 (2026-06-09) added environment variable credentials, together with deployments.

**Resulting minimums.**

| Requirement | Release that added it |
|---|---|
| Workload Identity Federation, interactive OAuth, auth profiles | 1.5.0 |
| Workspace targeting in the OIDC federation token exchange | 1.6.0 |
| Managed Agents vault validation | 1.7.0 |
| Managed Agents environment variable credentials | 1.12.0 |
| `--workspace-id` flag | 1.13.0 |

A deployment that federates into a specific workspace looks to 1.6.0, while a script that passes `--workspace-id` looks to 1.13.0.